**Running the entire Managed Agents service in-house**

A team may want agents, sessions, and session history kept on infrastructure that it operates, with the full Managed Agents service running there too. That goes further than self-hosted sandboxes, which cover only part of the service. The Claude Platform offering that fits is self-hosted Claude Managed Agents, which Anthropic launched on November 12, 2026.